Mariam maintains a large Python service and wants dozens of modules checked at the same time. When she hands the pieces out one by one in a Claude Code chat, she can't do anything else until each round comes back.

A dynamic workflow in Claude Code suits her job. It is a JavaScript script that orchestrates many subagents (workers that Claude spawns) at once. Mariam doesn't write that script herself. She describes the task, Claude writes the script for it, and a runtime executes it in the background while her session stays responsive.

Dynamic workflows come with all paid plans and with Anthropic API access, and they are also available on Amazon Bedrock, Google Cloud's Agent Platform and Microsoft Foundry. If Mariam is on Pro, she first turns them on from the Dynamic workflows row in `/config`.